**Finding out which permissions a role has, in Rust**

To check what permissions belong to a given role-based access control (RBAC) role, a developer using Anthropic's Rust SDK goes one level below the roles resource. The result comes back as `Page<RbacRolePermission>` from the endpoint `GET /v1/organizations/rbac_roles/{rbac_role_id}/permissions`. The accessor chain that reaches it is `client.organization().rbac_roles().permissions()`, and the method to await there is `list`, which takes a `PermissionListParams` value.